**Keeping control when an agent edits a website**

"Control stays with you," says the Webflow listing on the Claude marketplace, and it names how. A record of each agent action goes into the site activity log. Guidance on how the site should be built comes from Agent Instructions that the user writes. Existing workspace roles and permissions bound what an agent may do. These claims concern agents that reach a Webflow site through Webflow MCP, which links Claude to Webflow.